**Code Review: A Merge Prompt for Claude Code Worktrees**

A teammate runs parallel Claude Code instances in Git worktrees (complete project copies in separate directories, one branch each). They keep this merge prompt in a notes file and paste it in whenever a feature is done:

```
Merge the worktree in .trees/feature_a into main.
```

**Comment 1: make it a command.** Copying and pasting prompts is avoidable. Adding a `.md` file to `.claude/commands` creates a custom slash command in Claude Code, so save this as `merge_worktree.md` there.

**Comment 2: remove the hard-coded name.** A custom command can reference `$ARGUMENTS`, which is replaced with the arguments passed to it. Writing the path as `.trees/$ARGUMENTS` lets one file serve every worktree.

**Comment 3: spell out the steps.** The prompt should have Claude Code look at the finished work before merging, and it should say what to do about conflicts. Suggested version:

```markdown
Merge the $ARGUMENTS worktree in .trees/$ARGUMENTS.

1. Change into the worktree directory.
2. Examine the latest commit.
3. Change back to the root directory.
4. Merge the worktree branch.
5. Handle any merge conflicts. Use commands such as
   "git status" to list them.
```

**Comment 4: keep step 5.** Claude Code can resolve merge conflicts automatically, drawing on its understanding of the changes made in each branch.

**Comment 5: commit first.** When an instance finishes its feature, the work gets committed in the worktree and then merged back into the main branch. The merge itself is no different from merging any normal Git branch, and step 2 expects that commit to be there.